Ingrid is cleaning up a tool in Anthropic's Python SDK where the same failure is raised in three places. Her plan is to store the wording in a template string and write a small factory function that builds the exception each time.

The CLAUDE.md guide in anthropics/anthropic-sdk-python advises against that design: a message-format constant should not be paired with a `make_error()` helper. An error raised from more than one place gets a named subclass instead, one per failure. For tools, the subclass extends `ToolError`, the exception tools raise for an expected failure. Ingrid defines one such class and raises it in all three places.

Two related rules sit beside this one. A family of errors gets its own subclass, as `WorkloadIdentityError` does. A message used only once needs no class of its own and can stay inline where it is raised.